**Q: We run on Claude Platform on AWS. Can we add a trusted organization so our Managed Agents sandboxes can keep using its Claude keys?**

No. In Claude Managed Agents (beta), the trusted organizations list lets another organization's API keys and access tokens work in your sandboxes, but some organizations can't use it. It is unavailable when the session's organization, the one running the session, meets any of these conditions:

- It is on Claude Platform on AWS.
- It is on Claude Models on Google Cloud (Anthropic managed).
- HIPAA readiness is turned on for it.
- It belongs to a K-12 school or district.

Your organization matches the first, so move the Claude API calls that use the other organization's credentials out of your `limited` sandboxes.